When users can view a site in Claude Desktop's built-in browser but Claude's page tools are off for it, one cause is a failed site safety check, the lookup of a public site's address in Anthropic's site safety list. Browsing continues after such a failure while the tools remain unavailable there. On third-party (3P) deployments that turn the browser on with `builtinBrowserEnabled`, the firewall should let through the host of that list, `releases.claude.com`.